**Making Claude Code summarize only at compaction time**

Background summaries in Claude Code count toward usage, so you may prefer that the summary be written only at the moment the conversation compacts. Terminal users who see a **Precompute compaction** row after running `/config` can disable it there. The settings-file equivalent is the key `precomputeCompactionEnabled` with the value `false`. Be aware that in the desktop app and in the VS Code extension's chat panel, this value also disables idle compaction, the summarizing of long conversations you have left unattended.

```json
{ "precomputeCompactionEnabled": false }
```